**Private nuisance template (claim-chart skill)**

Private nuisance has four baseline elements in the claim-chart skill's element templates, which Anthropic publishes in its claude-for-legal repository. They are the plaintiff's interest in the use and enjoyment of land, substantial and unreasonable interference with that use and enjoyment, causation by the defendant's conduct (intentional or negligent), and damages. The entry cites Restatement (Second) of Torts § 821D as the origin of the baseline, and the controlling pattern instruction or statute takes precedence over it.